**Q: I'm less interested in games. Did early users build anything for everyday work with Claude-powered artifacts, like data or writing tools?**

They did, according to Anthropic's July 25, 2025 article introducing Claude-powered artifacts, the apps built in the Claude app that call Claude through an API. Anthropic named three work-oriented kinds. Data analysis apps let users upload CSVs and ask follow-up questions in natural language. Writing assistants help with everything from scripts to technical documentation. Agent workflows orchestrate multiple Claude calls for complex tasks. All three came from early users of interactive artifacts, alongside the games and learning tools that Anthropic also mentioned.